A paralegal who has just joined an in-house legal team opens a shared inbox and finds a message from a former customer asking what personal information the company holds about her. He wonders what to do first. The compliance-check skill in Anthropic's Legal Productivity Plugin, stored at `legal/skills/compliance-check/SKILL.md` in the anthropics/knowledge-work-plugins GitHub repository, treats such a message as a data subject request, meaning a request from the person whose data is processed. It sets out four intake steps. First, identify the request type. Second, identify the applicable regulation or regulations, which carry their own requirements and timelines. Third, verify the requester's identity. Fourth, log the request, including its response deadline. The skill assists with legal workflows but does not provide legal advice, so qualified legal professionals should review its assessments.